Mei is debugging a chat client for a museum's archive. Her client keeps the bookmark that it used to load the third part of the archive's resource list. Yesterday that bookmark worked; today the server answers it with an error, and her code retries it endlessly while still showing parts one and two from storage.

That bookmark is a pagination cursor, and the Model Context Protocol (MCP) specification, version 2026-07-28, covers the case. If a cursor becomes invalid, for example when the server returns an error for a previously valid cursor, the client SHOULD discard all cached pages and re-fetch from the beginning. Mei changes the handler to drop every cached page of that `resources/list` result, not only page three, and to send a new `resources/list` request without a `cursor`. This differs from ordinary expiry, where the client SHOULD re-fetch just the stale page using its cursor.